**Claude Tag routines and channel credentials**

Routines, the scheduled work set up in a Claude Tag channel, run with the channel's credentials. As a result, the listing of a channel's scheduled jobs and watches is also the permission picture for that standing work. Anyone in the channel can get the listing by asking Claude, for example, "@Claude what triggers do you have set up in this channel?"